Claude Desktop on 3P can reach a managed MCP server in three ways: HTTP, legacy SSE, or a local command. An entry can also make no connection at all and exist only to set a plugin server's tool policy, which is the policy-only option. The choice is made with the `transport` field in the `managedMcpServers` entry. A local server, labeled **Local command (stdio)** in the in-app configuration window, cannot omit the field, and `stdio` is the only value it accepts.

```json
{
  "name": "example-local",
  "transport": "stdio",
  "command": "/usr/local/bin/example-mcp"
}
```